In Anthropic's PHP SDK for the Claude API, `createStream` on `$client->messages` sends a request and hands back a stream of events. From SDK v0.5.0 on, its arguments are named parameters: `model` selects the Claude model, `maxTokens` sets the token limit, and `messages` holds arrays with `role` and `content` keys. A plain `foreach` reads the events one at a time.

```php
$stream = $client->messages->createStream(
    model: 'claude-opus-5-6',
    maxTokens: 64000,
    messages: [
        ['role' => 'user', 'content' => 'Write a haiku'],
    ],
);

foreach ($stream as $event) {
    // handle each event here
}
```